Not every side effect of signing in with the `org:admin` scope stays inside one terminal. Clearing `ANTHROPIC_API_KEY` and exporting `ANTHROPIC_AUTH_TOKEN` change just the shell where you typed those commands. One change, however, spreads to the rest of your shells, so a client in any of them that follows the CLI's current profile, such as `ant` itself, may act with admin rights over your Claude Console organization. The cause is that `ant auth login --profile admin --admin` sets `admin` as the active profile, and this lasts until you switch to another one.